An agent at Priya's online shop sends a thank-you note whenever a payment comes in. One customer received two notes for a single order after the agent restarted. Priya's quick patch compared amounts and times to guess which events were repeats.

The Events extension of the Model Context Protocol (`io.modelcontextprotocol/events`, currently in Beta) offers a reliable key. Each delivered occurrence has the shape `{eventId, name, timestamp, data, cursor}`, and `eventId` is stable for a given upstream event. The same payment delivered twice carries the same `eventId`.

Repeats are to be expected, because resuming from a cursor gives at-least-once delivery when the upstream is durable. Priya's client should remember the `eventId` values it has handled and discard any occurrence whose ID it has already seen. This deduplication applies within a subscription.